**Why a repository's `auto` or `bypassPermissions` default has no effect**

If you put `auto` or `bypassPermissions` in a project's `.claude/settings.json` or `.claude/settings.local.json` and Claude Code doesn't start in that mode, the file location is the cause. Those two permission modes aren't applied from project or local settings. Move the value to your user file, `~/.claude/settings.json`. Versions earlier than v2.1.257 did accept `bypassPermissions` from every file. The key involved is `permissions.defaultMode`, which is otherwise valid in all four settings files.

```json
{
  "permissions": {
    "defaultMode": "auto"
  }
}
```